Two kinds of Messages API request need an extra header when an application manages its own conversation summaries with Claude. The first is the request that asks for the summary, which includes the parameter below. The second is any follow-up request whose `messages` contain the signed summary block that came back.

```json
"compaction": {"type": "summarize"}
```

Both belong to on-demand compaction, a beta feature available on select models, and the header value they must send is `compact-2026-09-04`.